A Claude Code session that tries to transfer a repository, add a key or a person, delete a repository or organization, or fetch a token or secret with a saved credential can be refused on github.com's REST API. The refusal comes from the self-hosted Agent Proxy, a public beta, and it covers known requests of those types. For hosts other than that API, the limits on a saved credential are the rules you write and the permissions that the token itself carries.